**Q: I'm halfway through a job in Claude and want Codex to pick it up. My understanding is that XMemo can hand work to agents other than Claude. True?**

True. The `handoff-work` skill in the XMemo plugin for Claude prepares or receives an XMemo handoff between Claude sessions or compatible AI agents. The plugin's marketplace listing gives Claude, Codex, GitHub Copilot, and Kiro as examples of such agents. It is meant for cases such as switching agents or transferring unfinished work, which fits your half-finished job. Because the skill both prepares and receives handoffs, Claude can be on either side. XMemo is a user-owned memory that Claude shares with other AI tools.